AirOps' team found that Claude "reliably handled complex requirements without losing coherence," according to CEO Alex Halliday, speaking about the company's selection of Claude and its Opus model. He called this a key factor for content workflows, where a single generation step might involve brand voice guidelines, SEO constraints, competitive positioning and factual grounding simultaneously. AirOps, a marketing content platform, also uses Opus and Sonnet models to help design and configure content workflows for customers within its platform; Anthropic's case study does not give model versions.